**Do I need to build my own search backend for Claude?**

*I want my Claude API app to look things up online and read pages. I've written custom tools before, so I was planning a search function, a page downloader and the loop that sends results back. Is there a shorter route?*

There is. The Claude API offers web search and web fetch, which let Claude search the web and retrieve page content. Both are server-side tools: they run on Anthropic's side, unlike user-defined tools, which your application executes before returning a `tool_result`.

Your part is to include the tool definitions in the request, for example the types `web_search_20260318` and `web_fetch_20260318`. Claude then handles the queries, the fetching and the processing of results automatically.